A logistics engineer, Tomás, wants Claude to condense his routing agent's history, but the messages mix plain strings, tool calls and long tool outputs. He needs one readable text to hand to the summarizer.

Compaction, which replaces a conversation with its summary, starts with this rendering step when built by hand. The Python sample `demo_compact` in the Claude Cookbook (published March 20, 2026) formats each item by type. String content and `text` blocks become `[role] text`. The tool blocks are handled like this:

```python
elif bt == "tool_use":
    lines.append(f"[{role}→tool] {block['name']}({block.get('input', {})})")
elif bt == "tool_result":
    body = block.get("content", "")
    body = body if isinstance(body, str) else json.dumps(body)
    lines.append(f"[tool_result] {body[:200]}{'…' if len(body) > 200 else ''}")
```

Here `bt` is the block's type and `lines` collects the transcript. Non-string bodies go through `json.dumps`. Only the first 200 characters of each tool result reach the summarizer, so details further down are not in the transcript.